Someone can edit the tags on a claude.ai project and leave its `updated_at` in the Compliance API exactly as it was, so that timestamp is not a reliable signal of tag edits. The Activity Feed offers one, with a limit: it says which tag keys changed by ID only, and neither the key's text nor any value is included. Claude Enterprise organizations eligible for tags will find it under the activity name `claude_project_tags_updated`.